The **Cases, transcripts** field should display your bucket once Enterprise Frontier Safeguards (EFS, beta) is set up for a workspace on Claude Models on Google Cloud (Anthropic managed). To read it, open https://platform.claude.com/settings/workspaces in the Claude Console, select the workspace, and look under **Data retention**. Only your bucket counts as a pass. If the field isn't there, or it shows any other value, contact your Anthropic account team and keep real traffic off the workspace until you've done so.